**One field to pull out after redeeming the code**

Completing a sign-in takes a single value from the token endpoint's reply in Sign in with Claude (beta). The example reply also lists `access_token`, a `token_type` of `Bearer`, an `expires_in` of `3600` and a `scope` of `openid email`, but the access token isn't needed to sign anyone in. In Python, with `response` as the httpx response from the endpoint:

```python
response.raise_for_status()
id_token = response.json()["id_token"]
```

Validate that token before using its claims. The field that carries it is `id_token`.